**Q: Repo still points at an old Opus ID. Quick way to bump it without doing it by hand?**

Let Claude Code do the migration. From your project, enter this in Claude Code:

```text
/claude-api migrate this project to the latest Claude Opus model
```

The line begins with the `/claude-api` command, followed by a plain-language instruction that asks Claude Code to move your code to a newer model. It suits projects that call Claude Platform on AWS, where model IDs match the first-party Claude API. A codebase pinned to `claude-opus-4-5` is a natural candidate, because Claude Opus 4.5 is deprecated on that platform.